`event: error`, the server-sent event with which the Claude Messages API reports a problem mid-stream, is seen only by code that reads the raw stream. With an Anthropic SDK, the application never receives it. The SDK ends the stream, and an error is given to whatever code is reading that stream. An `overloaded_error` sent during high usage therefore surfaces as an error at the point of reading.